`iter.Current()` gives the Message Batch at the iterator's present position when a Go program lists batches with the Claude Go SDK. Message Batches are Messages API requests processed asynchronously. The iterator comes from `client.Messages.Batches.ListAutoPaging`, `iter.Next()` moves it forward, and fields such as `ID` are read from the value that `Current` returns.

```go
iter := client.Messages.Batches.ListAutoPaging(ctx, anthropic.MessageBatchListParams{Limit: anthropic.Int(20)})
for iter.Next() {
    fmt.Println(iter.Current().ID)
}
if err := iter.Err(); err != nil {
    log.Fatal(err)
}
```